**Decision guide: does the Owkin connector in Claude fit your project?**

The Owkin connector is a remote connector that lets Claude use Pathology Explorer, an Owkin AI agent that converts H&E pathology slides from the TCGA database into detailed insights you can query for drug discovery, drug development and clinical research. Three questions help settle whether it suits your work.

**Is the work research?** The integration is intended for pharma researchers and healthcare providers, and it is for Research Use Only. Typical users include translational and immuno-oncology researchers, novel drug discovery teams, drug development and biomarker discovery teams, digital pathology research groups, and companion diagnostic development groups.

**Is your cohort covered?** The slide-level features are available on 26 TCGA cohorts: TCGA_ACC, TCGA_BLCA, TCGA_BRCA, TCGA_CESC, TCGA_CHOL, TCGA_COAD, TCGA_DLBC, TCGA_ESCA, TCGA_HNSC, TCGA_KICH, TCGA_KIRC, TCGA_KIRP, TCGA_LIHC, TCGA_LUAD, TCGA_LUSC, TCGA_MESO, TCGA_OV, TCGA_PAAD, TCGA_PRAD, TCGA_READ, TCGA_SARC, TCGA_STAD, TCGA_THCA, TCGA_THYM, TCGA_UCEC and TCGA_UCS. Compare the cohort you plan to study with this list before designing an analysis.

**Is the model appropriate for your research question?** You can ask Claude directly, because the connector lets it query the technical specifications of the Pathology Explorer model, including the supported cell types and the pan-cancer training dataset:

```
Can you provide an overview of Owkin’s Pathology Explorer model and its capabilities?
```

Teams that need to check results independently have one more point in the connector's favor. Claude can retrieve the raw data behind an insight for verification or downstream analysis, such as a patient's breakdown of all cell types exported in parquet format.